**Error handling for a multi-step browser turn: can I word the skip message myself?**

*If step two of four throws, I planned to send "skipped" for the rest, or just omit them.*

Both plans are wrong for the Claude API's browser use tool (`browser_toolset_20260801`). When a call fails, stop running actions. The failed call gets a `tool_result` with `is_error: true` and your own description of the failure. Steps three and four each still need a `tool_result`, with `is_error: true` and exactly this text:

```
Not executed: an earlier action in this turn failed.
```

Step one keeps its normal result. All four results go in the next `user` message, each echoing `"toolset_name": "browser"`. Omitting any of them causes the next request to be rejected.